`workspace:developer` and `workspace:inference` are two Workload Identity Federation scopes on Claude Platform that overlap. Within the federation rule's workspace, each one covers Messages, with streaming and token counting, and Models. They differ in breadth. `workspace:developer` extends to all non-administrative Claude API endpoints in that workspace, among them Managed Agents and their sessions, Files, and Skills. `workspace:inference` stops at the inference endpoints, a group that includes the OpenAI-compatible chat endpoint.